**ToolUse block: what it contains**

A ToolUse block is the piece of a Claude assistant message that instructs the developer's code to call a tool. In Messages API responses, including those from Claude on Google Cloud's Vertex AI, it includes four things:

- An ID for tracking the tool call.
- The name of the function to call, such as `get_current_datetime`.
- Input parameters, formatted according to the JSON schema that the developer supplied for the tool.
- The type designation `"tool_use"`.